A consultant advising two clients, one on GitHub and one on GitLab, needs to know what can wake an agent when production metrics go wrong and where it should run. In the "closing the loop" play of Anthropic's AI-native SDLC playbook, the trigger can be a scheduled GitHub or GitLab workflow, a webhook from the existing monitoring stack, or a cron job inside the network. Claude runs stateless, either as a non-interactive step on a CI runner or as an Agent SDK service in a sandboxed container, so a loop can begin and end without anyone starting it.

Prerequisites are `intent.md` (the structured output that restarts the loop), Claude-accelerated PR reviews, hooks as an action boundary, and a CI/CD rollback path. The infrastructure includes a metrics store the detection script can query (Prometheus, the CI system's API or equivalents) and read access to the repository.